Logs from a Claude-powered market-research agent prove that it follows one prompt rule closely: it writes a checklist file before searching. The developer reasons that a followed rule must consume tokens, so removing it must save money.

Obedience and cost are separate questions in a cost-reduction search. One measured case counted which instructions the model actually engaged with. A forced-reasoning ritual was fully ignored, while a plan-file instruction was obeyed in 17 of 20 runs. Deleting all of it saved nothing, because per-run cost was bound by turn count and context growth. That finding is sharper than "models ignore dead text", since even the obeyed scaffolding was not where the cost lived.

The developer can still delete the checklist rule, but should measure cost on the frozen model's eval runs before crediting the deletion with any saving.